Regulation that updates itself whenever the rules change would remove friction for insurers at its point of origin. Anthropic's customer story on DXC Technology, which describes how the company uses Claude in its insurance platforms, attributes this future vision to DXC executive Bill Pieroni. His name for self-updating insurance regulation of this kind is "living code."